**Q: I maintain a script that creates vault credentials on the Claude API, and we may move it to AWS or Google Cloud. How much has to be rewritten?**

Less than a full rewrite. The Create a Credential examples (Managed Agents beta) for all three platforms send an identical JSON body and these three headers:

```
Content-Type: application/json
anthropic-version: 2026-10-21
anthropic-beta: managed-agents-2026-04-01
```

Only the URL, the authentication and the way the workspace is given change. The Claude API example calls `api.anthropic.com` with `Authorization: Bearer $ANTHROPIC_API_KEY`. Claude Platform on AWS calls `aws-external-anthropic.$AWS_REGION.api.aws`, signs with AWS SigV4 and sets the `anthropic-workspace-id` header. Google Cloud (Anthropic managed) calls `claude.googleapis.com` with a Google application default credentials access token and places the workspace ID in the URL path.